Members of a Claude for Government organization can still see a model in their Claude Desktop model picker even though it no longer works for them. The gap arises because access updates immediately, while the picker waits for the app's next start. Administrators close it by telling members to fully quit and reopen the app whenever a model is removed from the **Allowed models** of their seat tier.